Anthropic Sandbox Runtime (`srt`) follows what it calls a dual isolation model, which holds that effective sandboxing needs filesystem isolation and network isolation together. The project gives a reason for each half. Without file isolation, a compromised process could exfiltrate SSH keys or other sensitive files. Without network isolation, a process could escape the sandbox and gain unrestricted network access.